# Code Review: A Python Helper That Asks Claude for SQL

A teammate submitted a helper modeled on `ask_claude(query, schema)` from the Claude Cookbook notebook "How to make SQL queries with Claude". Here `build_prompt` is the teammate's own function that combines a table schema and a question into one string.

```python
import sqlite3
from anthropic import Anthropic

client = Anthropic()
MODEL_NAME = "claude-opus-5-5"

def ask_claude(query, schema):
    prompt = build_prompt(schema, query)
    response = client.messages.create(
        model=MODEL_NAME, max_tokens=2048, messages=[{"role": "user", "content": prompt}]
    )
    return response.content[0].text
```

**Setup: approved.** The two imports, the `Anthropic()` client and the model constant `claude-opus-5-5` all match the notebook. The package itself comes from `%pip install anthropic`.

**Request: approved.** One user message carries both schema and question, `max_tokens` is 2048, and the function is meant to hand back the SQL as a string, as the notebook's version does.

**Reading `content[0]`: change requested.** A Messages API response holds a list of content blocks, and the first one can be a thinking block. Position zero is therefore not a dependable place to find the SQL. Select the block whose `type` is `"text"`.

**No fence cleanup: change requested.** A Markdown code fence is the triple-backtick wrapper around code. Telling `claude-opus-5-5` to omit it does not rule one out, so the notebook removes any fence before the SQL is executed.

Replace the final line with these two:

````python
    sql = next(block.text for block in response.content if block.type == "text").strip()
    return sql.removeprefix("```sql").removeprefix("```").removesuffix("```").strip()
````